Years ago, Marguerite wrote a line in her SSH config that reaches the studio's render server by first launching another login to an in-between box. She now uses Claude Desktop to run Claude Code on the render server, and she notices her key agent is still being passed to the in-between box.

Her line is a `ProxyCommand` that runs `ssh`. Claude Desktop leaves settings such as `ForwardAgent`, `ForwardX11`, and `LocalForward` off on its own connection to the remote machine, whatever the config says. The `ssh` that a `ProxyCommand` starts is one of the exceptions: it can forward what the user's SSH config sets for the host that it signs in to.

To stop it, Marguerite removes the forwarding settings for that host, the in-between box, from her SSH config.